The pod for Claude Code's self-hosted Agent Proxy has been sitting in `ContainerCreating`, and Kwame, a DevOps contractor, knows why: the Secret that holds the proxy's key doesn't exist yet. He wants to load the key without it showing on screen or appearing as a command argument.

After limiting the pod's network access, he runs this in his own terminal, filling in his cluster context, namespace, and Secret name:

```bash
read -rs KEY && [ -n "$KEY" ] && printf '%s' "$KEY" | kubectl --context '<context>' -n '<namespace>' create secret generic '<secret>' --from-file=agent-proxy-key=/dev/stdin; unset KEY
```

The command reads the key without echo and creates a new Secret that contains the key alone, under the name `agent-proxy-key`. For the example Deployment, the Secret is named `agent-proxy-key` in the `agent-proxy` namespace. He avoids `kubectl apply` and `--from-literal`, which would copy the key into an annotation by default or put it on the command line.